`socketPath` is the variable that the RTMS quickstart in the Zoom plugin (Anthropic's knowledge-work-plugins repository) uses to hold the Socket.IO path of a Zoom Realtime Media Streams (RTMS) app. It checks whether the page URL's pathname includes the example prefix `/my-app` and picks the prefixed or unprefixed path accordingly. The value is then passed to `io` as `path`. Behind nginx with a path prefix, this path must match the nginx config.

```javascript
const socketPath = window.location.pathname.includes('/my-app') 
    ? '/my-app/rtms-socket' 
    : '/rtms-socket';
const socket = io({ path: socketPath });
```